**Q: What gave the Rocket Money team the idea for Rowan's self-repairing code? Was there a particular feature behind it?**

The pattern crystallized when the Rocket Money team saw Agent Skills. What mattered about Agent Skills was that the team could package executable scripts alongside instructions, where otherwise they would have had only prose. That fit the approach used in Rowan, Rocket Money's financial agent built on Claude: a routine task such as a subscription cancellation runs as code until something breaks it, usually a website change, and then an agent fixes the process and turns it back into code.